**Before I point Anthropic's Claude Code Setup plugin at our main project: my understanding is that it only looks at the code and won't edit anything. Have I got that right?**

Yes. The README of the Claude Code Setup plugin describes its skill as read-only: it analyzes a codebase but doesn't modify files. What you get back is a set of recommendations for Claude Code automations, such as hooks (automatic actions) or subagents (specialized reviewers). If the skill suggests an auto-format hook, for example, it does not write that hook into your project's files. The wider anthropics/claude-plugins-official repository still carries a general warning that you should make sure you trust a plugin before installing, updating or using it.